Suppose your company serves Claude to customers and has just finished enabling Enterprise Frontier Safeguards (EFS, a beta offering) for employees' own use of Claude. You created or linked the internal organization, which holds that staff usage, and configured EFS in a new workspace there. What remains is confirming the result. For that, open the EFS setup guide and work through the part titled "Check your setup."